"Automatic means hands-off," reasoned the developer of a craft brewery's batch logger, who left all approval handling out of the Python code. Most runs finish. An occasional one sits waiting.

The agent's tools use the Claude Managed Agents `auto` permission policy:

```python
"default_config": {"permission_policy": {"type": "auto"}},
```

That policy does not promise that every tool call proceeds without the client. When `auto` makes no determination about a call, the call's event arrives with `evaluated_permission` set to `"ask"` and pauses for a decision, exactly as calls do under the `always_ask` policy. The logger therefore needs a branch that checks `event.evaluated_permission == "ask"` and replies through `client.beta.sessions.events.send` with a `user.tool_confirmation` event, using `event.id` as `tool_use_id` and `"allow"` or `"deny"` as `result`. If no brewer is watching the run, the answer should be `"deny"`.